**Before opening a support ticket, give it sixty seconds**

A two-person team building a museum audio guide has just run the commands that let Anthropic check their cloud account. The Verification Portal answers "Couldn't verify access", and one of them starts drafting an email to support.

The email is premature. A cloud can take about a minute to apply the setup, so the first move while linking is to wait a minute and click **Try again**.

If verification keeps failing, the portal lists likely causes under the message, and the team should work through them. To compare what they ran with what was asked, they click **Back to instructions**, which shows the setup again.

When none of the listed causes fits, further checks exist for AWS (a resource control policy) and for Microsoft Azure (a Reader role that was granted to Anthropic's app in another way).